In Nov 2025 Anthropic published the engineering post "Effective Harnesses for Long-Running Agents", and in Mar 2026 it followed with "Harness Design for Long-Running Application Development". These two posts are where the patterns behind a Code with Claude 2026 take-home come from. That take-home, which ships the patterns as example hooks and a subagent for Claude Code, is the GitHub repo anthropics/cwc-long-running-agents.